**Stripe just threw an error at me and I honestly have no idea what it means. I've got the Stripe plugin installed in Claude. Is there a quick way to get it decoded?**

Use the plugin's `/explain-error` command. Type `/explain-error` and follow it with the Stripe error code or the error message you received, since either one works. The Stripe plugin for Claude then gives you three things: a plain English explanation of the error, its common causes, and remediation code. The plugin's listing in the Claude plugin marketplace counts error explanation among its key features and says the code examples come in your programming language.